**I put our logging mod in `appendPlugins`, so it should capture every event exactly as it was requested. Right?**

No, it captures something narrower. In Claude Code, mods are plugins that run code, and an event goes to each mod in turn. An organization's mod whose id is in `appendPlugins` in managed settings runs after all of the users' mods. It receives only the events that those mods pass along, and in whatever form they pass them. If a user's mod altered an event, you see the altered version, and if it didn't pass the event on, you see nothing.

To record what was requested before any user's mod touches it, list the mod in `prependPlugins` instead, adding `sec-default@builtin` there to keep the built-in guard.